An engineering company's counsel has two updates after a quarterly meeting. The trademark team has switched search vendors, and the developers want new dependencies reviewed on a different schedule.

She uses the ip-legal plugin from Anthropic's claude-for-legal repository, where `/ip-legal:customize` lists the sections of the practice profile so that she can change one item without repeating the setup interview.

The vendor switch belongs under Clearance and FTO, where FTO means freedom to operate. That section covers search vendors, clearance confidence thresholds and the FTO opinion format.

The review schedule belongs under OSS review, the section for open source software. It covers license tier policies, ship-blocker licenses and the review cadence for new dependencies. Marking a license as a ship-blocker makes `/oss-review` fail reviews that include it rather than warn.

The skill has Claude take one change at a time, confirming each before writing it.